A drop from 1 hour to 90 seconds, a 40x speedup, is the improvement in the pull request feedback loop that Anthropic reported in one of its customer case studies. The result came with support for hundreds of thousands of pull requests across the company's customers. That company was Graphite, the developer platform whose AI code reviewer is powered by Claude.